Lena is designing an admin dashboard for a news organization and wants a colored badge beside each bucket that the company has registered with Anthropic. She needs the full list of states so that none shows up as "unknown."

Each bucket is an External Storage object in the Claude API, a beta feature that requires `efs-2026-10-01` in the `anthropic-beta` header. Its `status.type` takes one of four values:

| `status.type` | Meaning |
|---|---|
| `pending_configuration` | The storage isn't verified yet. |
| `available` | It is verified, no Workspace has it attached, and Anthropic doesn't use the bucket. |
| `active` | At least one Workspace has it attached. |
| `draining` | No Workspace has it attached. A Workspace can attach it again unless `removal_started` is true. |

Both `available` and `draining` mean that nothing is attached, so Lena's badges should still tell them apart. For `draining`, the dashboard should also read `removal_started` before offering to attach the storage again.